`doc-schema` is the block of the html-plan plugin (Anthropic's claude-plugins-community repository) that shows a data shape as text in its own language. Its `lang` attribute is required and can be `ts`, `sql`, `proto`, `json`, `py`, `graphql`, or whatever the project states the shape in. For untyped code, the skill says to write a JSDoc typedef or an object literal with a comment per key, using `lang="js"`. The `title` attribute names the block, and an `id` lets the reader's edits survive a reload.

```html
<doc-schema id="table" lang="sql" title="scheduled_messages">
<script type="text/plain">
CREATE TABLE scheduled_messages (
  id       uuid PRIMARY KEY,
  send_at  timestamptz NOT NULL
);
</script>
</doc-schema>
```